**I unlinked our GitHub organization and then linked it again. Code Review should go back to covering all repositories by itself, right?**

No, you have to re-enable it. Claude Code 2.1.319 changed Code Review so that unlinking a GitHub organization also turns off that organization's All repositories setting. Relinking doesn't restore it: the setting stays off after you relink until you turn it back on. If you had All repositories switched on before the unlink, open the Code Review setting for that organization after relinking and turn it on again.